**Which object owns it? A sorting exercise for Claude Managed Agents in the Ruby SDK**

Finding the right call under `client.beta` is easier after asking whether a task concerns the agent or the session. The *agent* is the reusable, versioned definition and is created first. The *session* comes second and references that agent plus an environment.

| Task | Owner | Ruby |
|---|---|---|
| Set `model`, `system_` and `tools` | Agent | `client.beta.agents.create` |
| Choose the permission policy | Agent's toolset | `default_config: {permission_policy: {type: "auto"}}` |
| Disable one tool | Agent's toolset | `{name: "web_search", enabled: false}` in `configs` |
| Attach an environment | Session | `environment_id: environment.id` in `client.beta.sessions.create` |
| Give instructions | Session events | `client.beta.sessions.events.send_` |
| Read version history | Agent | `client.beta.agents.versions.list(agent.id)` |
| Archive | Agent | `client.beta.agents.archive(agent.id)` |

The two toolset rows both belong to the `agent_toolset_20260401` entry in `tools`. The policy goes in `default_config`, whereas per-tool settings go in the `configs` array, keyed by `name`. A session may override the model, prompt or tools for itself alone, using the `agent_with_overrides` form of `agent`.

Instructions travel as events addressed to a session ID. A user turn is a `user.message` hash with an array of content blocks, and the event stream should already be open when it is sent:

```ruby
client.beta.sessions.events.send_(
  session.id,
  events: [{
    type: "user.message",
    content: [{type: "text", text: "Review the auth module"}]
  }]
)
```

History and archiving take the agent ID instead. The version list spans pages, so it is iterated with `auto_paging_each`, and the archive call returns an object that records when archiving happened:

```ruby
client.beta.agents.versions.list(agent.id).auto_paging_each do |version|
  puts "Version #{version.version}: #{version.updated_at.iso8601}"
end

archived = client.beta.agents.archive(agent.id)
puts archived.archived_at.iso8601
```